**Incident Review: A Claude Support Chatbot Left Out a Product (Python)**

*What happened.* In this hypothetical case, a motorcyclist asked an Acme Insurance chatbot built on Claude whether the company covered two-wheelers. The bot said no, although Acme sells two-wheeler insurance.

*Which target was missed.* Response accuracy checks general company and product information against what Claude was given in context, and its target is 100 percent. A product list belongs to that category. Content generation effectiveness, which judges whether Claude knows when to produce something like a quote and how relevant and accurate it is, also targets 100 percent.

*Cause.* An edit to `config.py` had removed one line from the prompt block for the "Greeting and general guidance" task. Claude never saw the product. The team had written the prompt one part per task, so the search covered a single constant. The relevant lines after the repair, with the about blurb left out here:

```python
STATIC_GREETINGS_AND_GENERAL = """
<static_context>
Acme Insurance offers the following products:
- Car insurance
- Electric car insurance
- Two-wheeler insurance

Business hours: Monday-Friday, 9 AM - 5 PM EST
Customer service number: 1-800-123-4567
</static_context>
"""
```

*Rejected fix.* One engineer proposed copying the product list into the system prompt for emphasis. The team declined, because Claude works best with most prompt content in the first `User` turn. Role prompting is the sole exception, so the system prompt keeps the role description and company facts stay in the opening `User` message.

*Follow-up.* Engineers and the support team will add this question to their shared evaluations. Success criteria are meant to be written jointly with support staff and to carry measurable benchmarks, covering both Claude's task performance and the business impact of using it.